**My scripted `claude -p` calls feel slow to get going, and they don't need my hooks or MCP servers. Can I skip all that loading? What can Claude still do afterwards?**

Claude Code has a minimal mode for this, turned on with `--bare`:

```bash
claude --bare -p "query"
```

Scripted calls start faster because bare mode skips auto-discovery of your hooks and of skills, custom commands, subagents, MCP servers, auto memory and CLAUDE.md. Check that list first, since a script that relies on CLAUDE.md being found automatically won't get it. One exception exists for skills: those in a directory you pass with `--add-dir` still load.

Claude keeps access to Bash, file read and file edit tools. The flag also sets `CLAUDE_CODE_SIMPLE`.